**`--load-duration` and `--load-requests` in MCP Inspector load testing**

`--load-duration <sec>` makes an MCP Inspector load test stop starting calls after that many seconds. Calls already in flight still finish. Its default is `10` when `--load-requests` is not set. `--load-requests <n>` stops the run after that many calls have been started. If a command sets both flags, the run ends at whichever limit is reached first. Each of them requires `--load`.